Validating LX expressions is one of the uses that a Claude marketplace plugin for portfolio data advertises in its listing. Three tools are provided for these expressions: `lx_validate`, `lx_resolve`, and `lx_traceback_url`. They are part of Lumonic, the plugin that gives Claude access to the Lumonic workspaces and data available to the authenticated user, and to nothing beyond that.